Yusuf writes low-level Linux tools, and a trace of his program inside a sandbox shows some system calls returning `EPERM` and one returning `ENOSYS`. The sandbox is Anthropic Sandbox Runtime (srt), whose seccomp isolation layer keeps a command in the namespaces made for it. A second filter, beside the one for Unix sockets, answers `EPERM` to `unshare` and `clone` with the user-namespace or mount-namespace flag, and to `setns`, `mount`, `umount2`, `pivot_root` and the newer mount calls. It answers `clone3` with `ENOSYS`, which sends libc and the language runtimes to `clone`; a direct `clone3` call has no fallback.

The layer also sets `user.max_user_namespaces` to zero in the helper's own user namespace. These measures exist because a new user namespace would let a command remove the read-only binds that enforce write denies.